**Recovering coordinates on images you cannot resize**

Claude returns pixel coordinates in the image it processed, which is your upload after any server-side resizing. Resizing the image yourself before sending it through the Claude API removes the mismatch, but some pipelines receive images from an upstream system they can't modify. In that situation the correction moves to the output side: compute the dimensions of the image Claude processed, then convert the returned coordinates into normalized values or map them back onto the original.

The approach relies on the default behavior of the Messages API, which scales an oversized image down and does not refuse it. Two conditions end that default. An image block can set `"transformations": {"oversized_image": "error"}` to turn a resize into a rejection, and an image beyond the API's request limits fails with a validation error regardless.

Computing the processed size takes two inputs. The first is the pixel width and height of the image you uploaded. PDF uploads are therefore excluded: their pages are rasterized server-side at dimensions you don't control, so there is no known starting size. The second input is the pair of limits for the resolution tier of the model that handled the request:

| Tier | Edge limit (`max_edge`) | Visual token limit (`max_tokens`) |
|---|---|---|
| Standard | 1568 | 1568 |
| High-resolution | 2576 | 4784 |

These names are the parameters of the `resized_size` reference helper, which finds the largest aspect-preserving size satisfying both limits. Supplying the other tier's numbers raises no error. The helper returns the wrong resized dimensions, and every converted coordinate is shifted.